**Does the binding-controls beta need to be passed by hand?**

No extra step is required to get `thinking-binding-controls-2026-08-01` onto a preserved-thinking probe request: `drop_block_probe.py`, the Python script that checks whether replayed thinking blocks survive on models such as Claude Mythos 5.2, always sends that value. A bare invocation therefore suffices on the Claude API. If the application's live requests also carry some different beta, the probe can mirror it through the `--beta <value>` option.